In the hillclimb eval report tooling for Claude Platform, `state.json` is the one file that passes data from the adapter to the renderer. The adapter is the component that reads the run directory, whatever layout that directory happens to have. The renderer is the component that produces `report.html`. Nothing else serves as a handoff between the two stages, so `state.json` is what the adapter hands over and what the renderer works from when it builds the report.